Whenever Claude's reply misses, Tom, a real estate agent, closes the conversation and starts over from nothing. He has done it three times on one property listing and is losing patience.

He doesn't need to restart. When an answer from Claude isn't helpful, the user can give Claude feedback, and Anthropic names three forms it can take. Tom can send follow-up instructions, such as "Add a sentence about the renovated kitchen." He can offer a clarification, such as "The buyers I'm targeting are retirees, not young families." Or he can ask Claude to rewrite the answer: "Rewrite this in under 100 words with a calmer tone." Giving feedback is one of the four principles for getting good results from Claude, and each reply works best when it is clear and specific.